**Q: I assumed my client has to set an "async" flag on each tool call it wants run as an MCP task. Which parameter is that?**

There isn't one. MCP Tasks, the Model Context Protocol extension for long-running operations, is server-directed: for each request, the server chooses whether to create a task. Your client opts in once, through the extension capability `io.modelcontextprotocol/tasks`, and needs neither a per-request flag nor any per-tool warmup step.

In return, the client has to cope with either shape of response. A supported request such as `tools/call` may come back with the ordinary final result, or it may come back with a task handle that the client then polls. Write your handling code for both cases.